**Why a newly provisioned member received a Chat + Claude Code seat**

When new members of a legacy Claude Enterprise organization arrive holding the Chat + Claude Code seat without anyone choosing it, the cause is the default behavior of JIT or SCIM provisioning. On plans with the two legacy seat types, Chat and Chat + Claude Code, provisioned users are placed on the highest seat type that is available at the time they're added. A member who only needs the web, desktop, and mobile apps can be moved to Chat later. That manual change is made in Organization settings > Members by someone whose role is Admin or above.